**An unknown thread in the logs**

Logs from a wedding-seating planner show a thread nobody created. It appears, runs briefly and terminates. The developer wonders whether cleanup code is needed, and how to label it.

That thread is an advisor consultation in Claude Managed Agents (beta). When the agent's `advisor` setting is enabled, the primary thread can consult another model mid-turn. Each consultation runs as a platform-spawned thread named `anthropic.advisor`, which terminates itself when the consultation completes, so the app doesn't have to end it.

The reserved name identifies the events, but the field depends on the event. Thread lifecycle events, such as `session.thread_created`, carry it as `agent_name`. The advice reaches the primary thread as an `agent.thread_message_received` event, which carries it as `from_agent_name`. A log labeller should match `anthropic.advisor` in both fields. Advisor models aren't available on Amazon Bedrock.